Only two points from the Claude API's guidance on missing, cut-off or non-matching strict tool calls (calls to tools with `strict: true`) are usable on Claude Fable 5. One is to run tools only at the `tool_use` stop reason. The other is the warning on when to run tool calls. Everything else in "A strict tool call is missing or cut off" and "When a call doesn't match" is about models later than Claude 5.5, so it doesn't describe Claude Mythos Preview or models numbered 5.5 or lower.